Suppose every test task at one effort level runs in the morning and every task at another level runs in the evening. The gap in seconds between them on the Claude API may reflect traffic load, time of day or the network as much as the setting. Alternating among the levels throughout the test period spreads those conditions across all of them. This interleaving is the recommended way to time an effort sweep, the procedure that tries several effort levels on an eval to pick the one suited to the workload.